**Worked Example: A Door That Does Not Open**

Suppose a developer of an RPG Maker MZ game has a door that should open after a quest is finished, yet it stays shut. The developer has added Living World Kit Lite for RPG Maker, the plugin by oasis-b in the Claude marketplace. That plugin contains Living World Lite, which runs on the user's computer, the `rpg-maker-project` skill, and five slash commands: `/bug-hunt`, `/explain-map`, `/plugin-audit`, `/trace` and `/world-map`. This example uses three of the commands, as oasis-b's listing describes them, in one possible order.

**Step 1: look at the map that holds the door.**

```
/explain-map
```

This command takes one map of the project and walks through it, covering its events, its exits and what happens where.

**Step 2: follow the quest or the switch.**

```
/trace
```

A switch, a variable, an item or a quest can be traced with this command. It follows the chosen element through the whole game, beyond the one map, and finds why something does not happen. In this case the developer could trace the quest, or a switch that the door is supposed to depend on.

**Step 3: check the project for other bugs.**

```
/bug-hunt
```

The last command looks for bugs in the RPG Maker project and, for each one, explains how to fix it in the editor. The developer then makes those fixes in the RPG Maker editor.